Cake orders at a bakery come in through a chat, and its error log shows two kinds of 400 responses on follow-up turns. The developer recently trimmed those turns to the newest message using Claude API message threads (beta, header `message-threads-2026-08-12`), where a create request stores the conversation and continue requests extend it.

One kind comes from `system` or `tools` appearing on a continue request. Both are create-only fields, and blanking them doesn't help: even `"tools": null` returns a 400 error. Drop the keys completely, since the thread retains the original values.

The other kind carries the code `thread_fingerprint_mismatch`. It means a fixed field, such as `model` or `tool_choice`, has a value unlike the one on the create request. The error message names the differing fields, so the developer can restore those values or start a new thread with the full conversation.